**Q: Any prerequisites for letting Claude call my tools from code?**

That feature is programmatic tool calling, in which a tool marked `allowed_callers` can be called from Python that Claude writes and that runs in the sandbox. According to the Building blocks workshop README in `anthropics/cwc-workshops`, programmatic tool calling is generally available, and it has a requirement: the same request needs a code execution tool of version `20260120` or later.

The workshop's `02_programmatic_tools.py` shows the feature in a single Python file written against the plain Messages API.